**Seeing which batches a Workspace has**

A developer who wants an overview of every Message Batch in a Workspace, with the newest ones shown ahead of the older ones, sends a GET request to the path `/v1/messages/batches` on the Claude API. That operation is named List Message Batches, and it belongs to the beta part of the API reference. Its ordering needs no parameter: the latest batches are returned first.